**If sending or archiving fails inside my action handler, I should just let the error throw, right?**

The example handlers in the email-agent demo (claude-agent-sdk-demos repository, v2 Actions specification) take a different route. A handler is the async TypeScript function that executes a one-click action. The examples wrap their email operations in try/catch, log the failure at the `"error"` level through `context.log`, and return an unsuccessful result instead of throwing. The payment reminder handler's catch block shows the pattern:

```typescript
} catch (error) {
  context.log(`Failed to send payment reminder: ${error}`, "error");

  return {
    success: false,
    message: `Failed to send payment reminder: ${error.message}`
  };
}
```

The newsletter archiving handler does the same, with a message that begins "Failed to archive newsletters:" followed by `error.message`.